# Code review: porting a Create External Key call to Claude Platform on AWS

The change moves a curl script for the Claude API's beta Create External Key endpoint, which creates an organization-owned config for a KMS key, from `api.anthropic.com` to Claude Platform on AWS. These were the lines submitted above the unchanged `-d` body:

```bash
curl https://aws-external-anthropic.$AWS_REGION.api.aws/v1/organizations/external_keys \
    -H 'Content-Type: application/json' \
    -H 'anthropic-version: 2026-10-21' \
    -H "Authorization: Bearer $ANTHROPIC_API_KEY" \
```

**URL: approved.** The region sits inside the hostname, between `aws-external-anthropic` and `api.aws`, and the path `/v1/organizations/external_keys` is kept.

**Authentication: change needed.** The bearer API key is left over from `api.anthropic.com`. Claude Platform on AWS authenticates this call with AWS Signature Version 4, so replace that header with `--aws-sigv4` plus `--user` holding the access key ID and secret access key.

**Session token: add.** Anthropic's example for this platform also sends `$AWS_SESSION_TOKEN`, in the header `x-amz-security-token`. It supplements the signing credentials and does not replace them.

**Workspace: add.** The AWS example identifies the workspace through `anthropic-workspace-id`. The original script had no such line because the `api.anthropic.com` example doesn't send it, and neither does the Google Cloud (Anthropic managed) one.

The revised command:

```bash
curl https://aws-external-anthropic.$AWS_REGION.api.aws/v1/organizations/external_keys \
    -H 'Content-Type: application/json' \
    -H 'anthropic-version: 2026-10-21' \
    --aws-sigv4 "aws:amz:$AWS_REGION:aws-external-anthropic" \
    --user "$AWS_ACCESS_KEY_ID:$AWS_SECRET_ACCESS_KEY" \
    -H "x-amz-security-token: $AWS_SESSION_TOKEN" \
    -H "anthropic-workspace-id: $ANTHROPIC_AWS_WORKSPACE_ID" \
    -d '{"provider_config": {"kms_arn": "arn:aws:kms:us-east-1:111122223333:key/abcd1234-5678-90ab-cdef-000011112222", "type": "aws"}, "user_profile_id": "uprof_01SDCCSbTxrXDpWc1phhtcfK"}'
```